**What an omitted `thinking` field means across Opus versions**

The same Claude API request, with no thinking configuration at all, behaves differently depending on the Opus version. Sent to Opus 4.7 or Opus 4.8, it runs without thinking. Sent to Claude Opus 5, it gets adaptive thinking, because that model has thinking on by default and treats the missing field as equivalent to `thinking: { type: "adaptive" }`.